A used-car marketplace has Claude estimate prices. Claude weighs mileage and condition, looks up comparable listings with a tool, and must finish with a record the listing page can display. The developer fears that fixing the shape of that record will squeeze the reasoning into the same small fields.

It will not. With JSON outputs, the schema sent in `output_config.format` applies only to Claude's direct output. Thinking, tool calls and tool results all fall outside it. A supported model such as `claude-opus-5-6` can think freely about the car and still return JSON that follows the schema in its final response.

The boundary has a second consequence: the response schema does nothing for the arguments passed to the comparables tool. If invalid inputs break that lookup, the marketplace needs strict tool use, set with `strict: true` on the tool, which guarantees schema validation on tool names and inputs.